**The session object returned by Create Session**

Create Session (`POST /v1/sessions`) in the Claude Managed Agents beta answers a successful request with HTTP 200 and a session object. The object has `"type": "session"` and an `id` that begins with `sesn_`. Its other fields include `agent`, `environment_id`, `status`, `title`, `resources`, `outcome_evaluations`, `budget`, `async_tools`, `metadata`, `stats`, `usage`, `vault_ids` and `deployment_id`. This excerpt comes from the documented response:

```json
{
  "id": "sesn_011CZkZAtmR3yMPDzynEDxu7",
  "status": "idle",
  "title": "Order #1234 inquiry",
  "type": "session"
}
```